**`byProvider="anthropic"` and `modelSummaries` in Boto3**

`byProvider="anthropic"` is the argument that makes the Boto3 (Python) call `list_foundation_models` return the Claude models available through Amazon Bedrock. The response holds a `modelSummaries` list, and each entry's `modelId` is a base model ID, meaning an ID with no routing prefix, such as `anthropic.claude-opus-5`. Prefixed inference profile IDs come from a different tool, the AWS CLI command `aws bedrock list-inference-profiles`.

```python
import boto3

bedrock = boto3.client(service_name="bedrock")
response = bedrock.list_foundation_models(byProvider="anthropic")

for summary in response["modelSummaries"]:
    print(summary["modelId"])
```